Last month a policy owner tightened the network limits for one kind of agent and signed the new file. Now she wonders whether someone could restore the old, wider file and have it accepted.

In the openshell-policy reference in Anthropic's claude-quickstarts repository, they could. That file is the ceiling, the signed statement of the most network access any Claude Managed Agents session of that kind may hold. A ceiling's signature carries no serial or date, so an older signed ceiling and its signature, put back in place, still verify. The reference's ARCHITECTURE.md lists this as the open point "Ceiling rollback".

It offers two remedies. She can keep the `policy/` directory where the agentpolicy account cannot write ceilings. Alternatively, she can add a serial that verifiers compare with the ledger, the record of every proof, decision, stop and change of policy.